**Interrupting Claude Code in the middle of compaction**

Stopping Claude while Claude Code is summarizing the conversation leaves that conversation exactly as it was, which means it remains big enough to require compaction. To continue, compact it yourself with `/compact`, then resend your message. Updating to v2.1.304 or a newer release prevents a repeat of the problem, because on earlier versions an interruption at that point could finish the turn with the error `Prompt is too long`.